**Q: The MCP Apps plugin on the Claude marketplace: its skills target the MCP Apps SDK, correct?**

Yes. The plugin's listing on the Claude marketplace sums up its contents as "Skills for creating MCP Apps with the MCP Apps SDK," so the MCP Apps SDK is the toolkit those skills are built around. What the plugin supplies is a set of skills, and what you produce with them is MCP Apps. The same listing carries the Anthropic verified label and presents the plugin as a Claude Code skill for building MCP Apps with interactive UIs.